Six practices make an upstream vulnerability report worth a maintainer's attention, in Anthropic's view. Four concern the content: a plain-language statement of the bug and its impact, a walk through the code path, a working reproduction, and a proposed patch. Two concern conduct: saying upfront whether AI was involved, and deferring to the maintainer's judgment. The list appears in Anthropic's security guidance titled "Preparing your security program for AI-accelerated offense."